A volunteer coding a community radio helper has a Python function that looks up the time, and she is unsure what form the answer should take when she reports it to Claude. Her first idea was to drop in whatever Python object the function happened to produce.

In the Claude API, a function's output travels in a tool result block, and the `content` property of that block holds the output from running the tool, serialized as a string. A time becomes text such as `"12:47:13"`:

```python
{
    "type": "tool_result",
    "tool_use_id": tool_use.id,
    "content": "12:47:13",
    "is_error": False
}
```

So she converts the return value to a string before placing it in `content`. In this example `tool_use` is the block in which Claude requested the call, and the finished result block goes inside a user message.